**What tools does the Zoom Whiteboard MCP server expose? The names in my client's UI have extra namespacing on them, so I'm not sure what's canonical.**

The `zoom-mcp/whiteboard` skill in the partner-built Zoom plugin (anthropics/knowledge-work-plugins) lists eight tools as the current Whiteboard MCP tool surface:

- `list_whiteboards`
- `get_a_whiteboard`
- `create_a_whiteboard`
- `create_a_whiteboard_by_script`
- `create_a_whiteboard_for_brainstorming`
- `create_a_whiteboard_for_meeting_summary`
- `create_a_whiteboard_for_strategy_analysis`
- `update_a_whiteboard_metadata`

Your client's display is a known quirk. Some MCP clients namespace server tools in their UI, so the skill says to treat the raw tool names in this list as authoritative.